Halfway through moving a real estate listing generator from an older Claude version to Claude Sonnet 5.6, a solo developer hits a problem he cannot explain. He has followed the Claude Sonnet 5.6 migration guide, Anthropic's document for moving to that model from previous Claude versions, and has spent two evenings changing things by guesswork.

He does not have to keep working alone. Developers who encounter any issues while migrating to a newer Claude model can contact Anthropic support, and his stalled upgrade is such an issue.

Claude Platform also offers three references for migration help. The API overview gives detailed specifications, the Models overview has performance comparisons, and the Claude Platform release notes list API updates. He can check his requests against the API overview, look through the release notes for a relevant update, and contact support about the issue he ran into.